**Changing the model won't bring forced tool calls back in this configuration**

Some Claude models reject forced tool calls and others accept them, so switching models is sometimes a fix. One request setting removes that option, because it blocks forcing on all Claude models: `thinking: {"type": "enabled"}`, called manual extended thinking. A Messages API request that includes it should leave the decision to Claude with a `tool_choice` of type `auto`. The instruction about when to call the tool, such as "query the product database for any price question", then belongs in the prompt.